Hana, a freelance illustrator, has started talking with Claude aloud while she sketches. She would like a different-sounding voice, she sometimes prefers another language, and she wonders what else she is able to adjust.

Voice mode, Claude's spoken conversation feature, has its own settings, and they cover four things. The listening mode is either hands-free, where Claude listens throughout, or push-to-talk in the iOS and Android apps, where it hears her only while she holds the button. The language setting offers many languages beyond English, in beta; Claude does not detect language automatically, so she chooses it before starting.

The voice Claude speaks with is picked from several options. On paid plans, Hana can also choose the model behind the conversation, with her usual chat model as the default.